**Code review: recovery logic for a Plugins API create (Python)**

This helper runs when a Create a plugin request to Claude Platform's Plugins API has failed, been resent, and not succeeded. The caller passes the resend's status and the plugin it fetched using `details.plugin_id`.

```python
def after_resend(status, plugin):
    if status == 409:
        return "use_existing" if plugin else "give_up"
    return "resend_now"
```

**Comment 1: the plugin is adopted without proof.** A `409 plugin_name_taken` with a `details.plugin_id` does not show that our earlier attempt made that plugin. Go on with it only if it is ours and its `created_at` is not earlier than our first attempt, with allowance for clock differences between us and the server. Every other `plugin_name_taken` case goes to the error guidance for that code.

**Comment 2: add the ownership test.** The plugin's `created_by` must be an `api_actor` whose `api_key_id` belongs to our key. Read the ID from an earlier upload made with the same key. If `release_notes` must be compared too, fetch the version named by the plugin's `latest_version_id` and read the field there.

**Comment 3: other responses are lumped together.** Anything other than success or `409 plugin_name_taken` should follow the failed-upload rules for its status. A `413` needs its cause fixed, a `429` needs a wait for `retry-after`, and a `409` for another reason has its own entry in the Create a plugin failure table.

**Comment 4: `resend_now` has no pause or ceiling.** Back off between uploads, set our own limit, and keep the `request_id` so that we can stop and contact support with it.